An architecture firm tells its vendor, a building design assistant powered by Claude, that it has connected its own storage bucket. The vendor's developer wants to see from a Python notebook which buckets are registered under that firm.

For Enterprise Frontier Safeguards (EFS) with a customer-held bucket, the Admin API lists these buckets as External Storage. The Anthropic Python SDK exposes the list under the client's `beta` namespace, and the call needs an Admin API credential:

```python
client = anthropic.Anthropic()

storages = client.beta.organization.external_storage.list(
    user_profile_ids=["uprof_011CZkZCu8hGbp5mYRQgUmz9"],
)

for storage in storages:
    print(storage.id)
```

The developer replaces the sample value with the firm's user profile ID, and the loop prints the ID of each registered bucket. The `user_profile_ids` list can hold up to 10 IDs, and an empty entry in it matches storage that the vendor holds itself.